**None of us ever configured anything about Slack guests for Claude Tag. What policy are we on?**

You're on the restrict policy. The `guest_policy` setting controls what Claude does while a Slack guest is in the channel, and when no level sets it, this value applies:

```json
{"type": "restrict"}
```

In the Claude Tag API (beta, for Claude Enterprise organizations only), the setting takes a guest policy object, not a plain string. It's inherited from the nearest level that has a value: the channel, then its workspace, then your organization's Slack defaults. Check those broader levels before assuming that the fallback applies. In claude.ai, the setting is labeled **How should Claude work in channels with guests**.